**I've written plenty of trial summaries and I'm curious how the Clinical Trial Forecast skill wraps up its version. What comes after the narrative?**

Three headings close the document. The skill's `trial_checklist_condense` prompt has Claude write `analysis_markdown`, the analysis document for a single trial, with a title line and a narrative for each worker group. It then ends with these, in order:

1. "Key facts", which holds 8-15 one-line facts with citations.
2. "Gaps and paper requests".
3. "Adjacent findings".

Only "Key facts" is given a count and a format. The 2,500-word limit applies to `analysis_markdown` as a whole. Separately from the document, the prompt also asks Claude to return `key_facts` and `gaps` as lists.